# Worked example: scoping `find_one_by` by prefix and depth

Suppose a memory store, the container for text documents called memories, holds these three paths:

- `/notes/todo.md`
- `/notes/drafts/plan.md`
- `/notes-archive/todo.md`

Each follows the rules for the `path` attribute of the Anthropic Terraform provider's `anthropic_beta_memory` data source. A path starts with `/`, is no longer than 1,024 bytes and is unique within the store. Paths are also case-sensitive, so `/Notes/todo.md` would be a different path from `/notes/todo.md`.

The data source's nested `find_one_by` attribute has three optional fields: `depth`, `path_prefix` and `view`.

```hcl
data "anthropic_beta_memory" "example" {
  memory_store_id = "memstore_..."
  find_one_by = {
    path_prefix = "/notes/"
    depth       = 1
  }
}
```

**Prefix.** `path_prefix` keeps only memories whose path starts with the given value. It must end with `/` and it matches whole segments, so `/notes/` matches `/notes/todo.md` but not `/notes-archive/todo.md`. Leaving it out would list the whole store. The value appears in request URLs, so it must not include secrets or personally identifiable information.

**Depth.** `depth` is a Number that sets how far below the prefix to list. With `1`, only direct children are listed: `/notes/todo.md` qualifies, while deeper memories such as `/notes/drafts/plan.md` are grouped into `memory_prefix` items. At the default of `0`, every memory below the prefix is listed, which covers both memories under `/notes/`.

**View.** The example omits `view`, so it takes the default `basic` and `content` is `null`. Choosing "full" would include the text, with at most 20 items on a page.